**`retention_sweep`: what a missing event means in Claude Code**

`retention_sweep` is the OpenTelemetry event that reports Claude Code's cleanup of local data past the retention period, and its absence is not a failure on its own. A machine working as intended can go without it for reasons such as these. If nobody starts Claude Code, no sweep runs and the data stays until the next launch. A session that stays open gets at most one sweep. A sweep still unfinished when the session exits emits nothing, and the same holds for one that stops on an unexpected error.